Yuki is designing an automated pipeline for a marketing agency. She is unsure whether to run steps side by side, feed one into the next, sort requests to different handlers, or let Claude decide its own steps.

These design choices are the topic of "Agents and workflows", the last topic section of the Claude Academy course "Claude with Google Cloud's Vertex AI". After an opening lesson of the same name, three lessons cover workflow patterns: Parallelization workflows, Chaining workflows and Routing workflows. Agents and tools and Environment inspection come next. The lesson Workflows vs agents addresses her comparison most directly. A quiz on agents and workflows closes the section, just before the course's final assessment.